**Telling Anthropic where an issuer's public keys come from**

Verifying a JWT signature takes the issuer's public keys, and Workload Identity Federation on Claude Platform offers three sources for them: `discovery`, which is the default, `explicit_url`, and `inline`. Fields belonging to one mode cannot be combined with another's. An issuer whose TLS comes from a private CA can add the optional `ca_cert_pem` string in the first two modes. The choice is made at issuer registration through the `type` value of the `jwks` field.